Your company certificate authority (CA) should stay out of a Claude Enterprise MCP tunnel deployment. When you supply a CA and its key, the key is placed in the deployment, where anyone who can read the namespace's Secrets (Kubernetes) or the `data/` directory (Docker Compose) can read it. When replacing a CA that you supplied, create the new one for that tunnel only, in a new, empty directory.